The `sub` claim in a GitHub Actions identity token records the repository and the trigger context of the workflow run. Workload Identity Federation, which lets workflows exchange that token for Claude API access, matches federation rules against it. A push to a branch yields `repo:<owner>/<repo>:ref:refs/heads/<branch>`. A pull-request run yields `repo:<owner>/<repo>:pull_request`. An environment-gated deployment yields `repo:<owner>/<repo>:environment:<name>`.